**Walkthrough: feeding hits from an external search service to Claude in Python**

A gardening app already queries an external search service before it calls Claude. Because the hits exist before the request is made, no tool definition and no tool call are required: the Messages API accepts `search_result` blocks straight in a user message's `content` array. Results pre-fetched from your own search infrastructure, or cached from earlier queries, suit the same pattern. When content should be fetched at runtime, return the search results from a custom tool instead.

```python
from anthropic import Anthropic
from anthropic.types import TextBlockParam, SearchResultBlockParam

client = Anthropic()

hits = [
    ("https://example.com/tomatoes", "Growing Tomatoes", "Water tomatoes at the base in the morning."),
    ("https://example.com/mulch", "Mulching Basics", "Mulch keeps soil moist between waterings."),
]

content = [
    SearchResultBlockParam(
        type="search_result",
        source=url,
        title=title,
        content=[TextBlockParam(type="text", text=text)],
        citations={"enabled": True},
    )
    for url, title, text in hits
]
content.append(TextBlockParam(type="text", text="How should I water tomatoes?"))

response = client.messages.create(
    model="claude-opus-5-6",
    max_tokens=1024,
    messages=[{"role": "user", "content": content}],
)
print(response)
```

Both typed helpers come from `anthropic.types` in the Python SDK. Each hit becomes one `SearchResultBlockParam`, the question follows as a `TextBlockParam`, and everything travels in one user message through one `client.messages.create` call.

The question says nothing about citing. With citations enabled, `claude-opus-5-6` adds them automatically wherever its answer uses the hits, exactly as it would had the same blocks come back from a tool. Citations are off unless you enable them, and all search results in a request must share the same setting.

This layout is specific to the Messages API. Managed Agents takes `search_result` blocks only inside tool results, so the user-message form shown here does not carry over to it.